The second time a mistake shows up in Claude's PR review is the trigger to write down its correction, and the writing happens during that review. Starting with the following pull request, the mistake gets caught, since Claude's review reads the file holding the correction. That file is `CLAUDE.md`. Upkeep runs in the other direction too: if a pull request's change leaves `CLAUDE.md` out of date, the review points that out.